Markets moved sharply overnight, and a portfolio manager learned of the effect on his clients' holdings only at the next scheduled review. He asks his technology team whether portfolios can be watched around the clock.

In Anthropic's financial services guide to building autonomous AI agents, risk assessment and rebalancing becomes continuous with 24/7 portfolio monitoring. Amazon EventBridge triggers Claude's analysis based on market events or client changes, and thousands of scenarios are evaluated using Monte Carlo simulations.

Claude then explains its recommendations, considering tax implications, transaction costs and client constraints. The guide places those constraints in RDS and keeps audit trails in Amazon S3. For the manager's team, the components are therefore EventBridge as the trigger, Claude for analysis and explanation, RDS for client constraints and Amazon S3 for the audit record.